**Q: I have about 150 Salesforce records to write, a mix of Accounts and Contacts. One call or many? And where does `allOrNone` go?**

One call is enough. Salesforce's sObject Collections endpoints, `POST`, `PATCH` and `DELETE /composite/sobjects`, handle up to 200 records per call, of the same or mixed `attributes.type`. As the salesforce-api skill in Anthropic's claude-tag-plugins repository describes them, `POST` creates records and `PATCH` updates them, in which case each record needs its `Id`. The location of `allOrNone` depends on the method: it is a query param for `DELETE` and a body field for `POST` and `PATCH`.

Two related endpoints cover other cases. `PATCH /composite/sobjects/{type}/{extField}` upserts up to 200 records by external ID, and `GET /composite/sobjects/{type}` batch-reads records using comma-separated `ids` and `fields` params.